An administrator who wants Claude Desktop on 3P (third-party) to use an API key for Azure AI Foundry inference cannot enter that key through the Admin Console, where the setting is unavailable. The setting itself is a string, appears in the app as "Azure AI Foundry API key", and has been supported since Claude Desktop version 1.2581.0. Its managed-configuration key is `inferenceFoundryApiKey`.